Halfway through a survey of a bank's legacy applications, a program lead's session dies. He has two worries: that the finished work is lost, and that separate agents may have scored size in different ways. The portfolio workflow of the code-modernization plugin for Claude Code, `code-modernization:modernize-portfolio-assess`, addresses both.

Each survey agent returns a row of metrics for its system, and the workflow computes the COCOMO index in code. That index is a relative size measure for ranking systems, and because the workflow calculates it, every row uses the same formula.

For the interruption, the `modernize-assess` command says to relaunch with `resumeFromRunId` if the session dies mid-sweep. Systems that had already finished return from cache.